A screenplay subtitling service has a unit test asserting that every Claude refusal contains a discount token for the second attempt. The test passes for short clips and fails for feature films, where the requests turn on `resumption` to use Resumable Messages.

The failure is expected behavior, and the assertion is wrong. The token comes from fallback credit, a Messages API beta that reduces the caching cost of retrying a refused request on another model. When a request with `resumption` turned on is refused, two fields in the refusal are `null`: `fallback_credit_token`, and `fallback_has_prefill_claim`, the flag that otherwise says whether a second model can continue the partial answer. Such a request can't send `fallback_credit_token` either.

The saving is still reachable for the feature films. Retry on another model the Resumable Messages way, where the resumption token gives the same credit.